Olu runs a small web studio and has just picked a background scene for a client project. The command answers, but it adds a remark that the window may not draw themes yet. He wonders whether his choice was lost.

The Theme examples plugin from Anthropic needs a version of Claude Desktop that draws a mod's backdrop, the scene a plugin like this one supplies, behind the chat. Where no window has said that it draws one, every command still answers. Applying a theme, previewing one or typing `/fireworks` then adds that this window may not draw themes yet.

Olu's choice was kept: a theme applied to the project with `/custom-theme <name>` is saved all the same. To see the scene, he needs a version of Claude Desktop that draws the backdrop.